`CLAUDE_RUNNER_EXIT_REASON` tells the `post-session` lifecycle hook of a Claude Code self-hosted runner how a session ended. It takes one of four values:

- `completed`: the Claude Code process exited normally, or exited by itself after the session was archived or deleted.
- `failed`: the process crashed, or setup failed after it started.
- `interrupted`: the session was stopped or taken off this runner.
- `abandoned`: reserved for a session another runner claimed; the hook doesn't currently fire in that case.

Self-hosted environments are in public beta on Team and Enterprise plans.